**The 0.75 MB content limit on Anthropic SDK spans**

Each OpenTelemetry span from the Anthropic SDK has a content limit of 0.75 MB by default. A different per-span limit can be chosen from the environment with `ANTHROPIC_OPEN_TELEMETRY_TRACES_MAX_CONTENT_BYTES`, or in code with the option `traces.max_content_bytes`. That same option is written `Traces::max_content_bytes()` in Rust, `option.WithOpenTelemetryTracesMaxContentBytes()` in Go, `Traces.MaxContentBytes` in C#, and `traces.maxContentBytes` in TypeScript, Java and PHP.